**Timeouts under load with a short `timeout` setting**

*I set `timeout: 20` on my `Anthropic::Client`. During traffic bursts some Claude API calls time out. I assumed the clock only starts once the request is actually sent. Doesn't it?*

No, waiting time counts as well. Each client in the Anthropic Ruby SDK has an HTTP connection pool, 99 connections by default. Once all of them are checked out, further requests wait until a connection becomes available, and that time in the queue counts toward the request timeout. With a 20-second limit, seconds spent queuing during a burst come out of those 20 seconds.

A timeout raises `Anthropic::Errors::APITimeoutError`, and requests that time out are retried by default. For comparison, the default timeout for non-streaming requests is 10 minutes.